**Q: Can a project plan be too specific at the start?**

According to the scientific-problem-selection skill in Anthropic's Bio-Research plugin, it can. The trap "Too Many Fixed Parameters" warns that fixing too many parameters at the outset creates a poor technique-application match. Its example of over-constraining is: "I will use spatial transcriptomics to study antigen-presenting cell and T cell interactions in the tumor microenvironment." That statement fixes the technique (spatial transcriptomics), the cell types and the context all at once, so the project fails if any assumption fails. The skill's self-check is whether more than 2 parameters were fixed before starting.